Who converts a Security posture activity into a standard security event format, and at what point? You do, in code that sits after the step that reads from the Anthropic Compliance API and before the step that writes to storage. That code follows the field-by-field mapping Anthropic publishes, and the format it produces is the Open Cybersecurity Schema Framework (OCSF), an open schema for security events, at version 1.6.0.